A landscaping contractor finished a patio job in June but won't be paid until July. He wonders what settings will be used for his June summary, since he has never said how he keeps his books.

When Claude runs the month-end-prep skill from Anthropic's small-business plugin, the skill tells it to pull the QuickBooks Profit and Loss report through the QuickBooks connector with three settings. The date range runs from the first day to the last day of the target month, here June 1 to June 30. All accounts are included. The accounting method is Accrual, unless the user has said that they run cash-basis. Because the contractor has said nothing, the instruction is to use Accrual. If his business is actually on cash-basis, he needs to tell Claude, since that statement is the condition for departing from the default.